**Can a member with Can manage delete other people's comments?**

*We've run attestations with Owners only so far. If I hand out Can manage on the Security posture page in claude.ai, can those members touch comments they didn't write? And can we restore a comment after a clear?*

They can touch them. **Can manage** lets a member replace comments and delete them, and that includes comments that other members saved.

Restoring is not possible. Clearing an attestation deletes the comment attached to it, and that deletion cannot be undone. The result is the same no matter who performs the clear, whether it is an Owner or a member with **Can manage**.